# Decision guide: where to run Claude adaptive thinking on Google Cloud or Foundry

With adaptive thinking, Claude chooses per request whether reasoning is worthwhile and how much to do. A team comparing Claude Models on Google Cloud (Google managed) with Microsoft Foundry can settle availability with three questions.

**Does the app call the Messages API or use Managed Agents?** Google-managed Google Cloud, Foundry hosted on Anthropic and Foundry hosted on Azure each list adaptive thinking for the Messages API alone. None of the three has a Managed Agents entry. The platforms that do list Managed Agents for this feature are the Claude API, Claude Platform on AWS and Claude Models on Google Cloud (Anthropic managed).

**Is the model Claude Mythos Preview?** If so, none of those three Messages-only options lists it for adaptive thinking. The Claude API does, for both the Messages API and Managed Agents.

**Is the model on the Google-managed list?** That list covers these models:

* Claude Opus 5.6, 5.5, 5, 4.8, 4.7 and 4.6
* Claude Sonnet 5.6, 5.5, 5 and 4.6
* Claude Haiku 5.5
* Claude Fable 5.2, 5.1 and 5
* Claude Mythos 5.2, 5.1 and 5

Foundry hosted on Anthropic matches it model for model, so adaptive thinking availability gives no reason to prefer one of those two over the other. Foundry hosted on Azure is narrower. A workload built on any Claude Fable or Claude Mythos model, on Claude Opus 5.6, 4.7 or 4.6, or on Claude Sonnet 4.6 finds its model listed under Foundry's Anthropic hosting and not under Azure hosting.